Subgroup analyses in the clinical-trial-protocol skill, from Anthropic's life-sciences repository, are treated as exploratory and are not adjusted for multiplicity, meaning the testing of multiple subgroups. The skill therefore calls for cautious interpretation because of the risk of false positives. Results are reported in the exploratory analyses section, clearly labeled as exploratory, with limitations acknowledged. If the treatment × subgroup interaction has p < 0.10, the difference is described and its exploratory nature is noted.